`org_claude_code_managed_settings_profile_created` is the Claude Compliance API activity that records the creation of a Claude Code managed-settings profile for an organization. Its `profile_id` is the tagged ID (`cmsp_...`) of the created profile, its `current_version` is the profile's initial version number, and `attestations` is an optional array of objects. Profile contents are referenced by identifier and version; the settings document itself is not part of the activity record.